`stop_reason: "pause_turn"` on a Claude Messages API response means that the server-side sampling loop running server tools, such as web search, has spent its iterations. The default allowance is 10 per request. To continue, add the paused response's `content` to `messages` as an `assistant` message with no edits, keep the same `tools`, and send the request again. If the response included a `container`, pass its ID as well. Requests that enable Resumable Messages (beta) continue with a resumption token instead.

```python
if response.stop_reason == "pause_turn":
    messages.append({"role": "assistant", "content": response.content})
    if response.container:
        container_id = response.container.id
```